A wedding-planning app's developer ticked "storage verified" off the release checklist as soon as the connection test for the team's Amazon S3 bucket passed, and scheduled nothing further for it.

That checklist needs one more item. With customer-owned storage in Enterprise Frontier Safeguards (EFS, in beta), which keeps a workspace's Sealed Safety Data in a bucket in your own cloud account, a pass in **Test setup** isn't the final check. Anthropic runs the same checks again the first time you select the bucket for a workspace and save, so the save can still be refused.

The developer should select the bucket in the workspace, save, and only then mark the job done. If Anthropic refuses the bucket, the Claude Console opens a dialog with the failed checks. Possible causes are a change made since the test, or another Anthropic organization having used part of the setup.